A blogger who reviews consumer goods wants to find merchants, look for affiliate programs and check brands from inside Claude. Before adding anything, she wants to know exactly which operations an add-on offers.

The droplinked plugin in the Claude marketplace lists seven tools for discovering and verifying products across droplinked's KYB-attested merchant network:

- `find_inventory`
- `find_merchant`
- `get_feed`
- `find_affiliate_programs`
- `verify_brand_attestation`
- `get_brand_attestation_status`
- `get_trust_fabric_stats`

Going by the names, `find_merchant` and `find_affiliate_programs` match her first two goals, while `verify_brand_attestation` and `get_brand_attestation_status` concern brand attestation. The remaining three tools are `find_inventory`, `get_feed` and `get_trust_fabric_stats`. The listing describes the plugin as "Read-only agentic-commerce discovery." She can add droplinked with the "Add to Claude" link on its marketplace page.